# Worked Example: Shipping the `local-files` Server as an MCPB

This walkthrough follows the `build-mcpb` skill from the mcp-server-dev plugin (anthropics/claude-plugins-official on GitHub). The example is `local-files`, a Node MCP (Model Context Protocol) server that lists and reads files. The goal is an MCPB bundle: one `.mcpb` file containing the server and its runtime.

**1. Create the manifest.** The first time, let the tool build `manifest.json` interactively:

```bash
npx @anthropic-ai/mcpb init
```

**2. Install and bundle the code.**

```bash
npm install
npx esbuild src/index.ts --bundle --platform=node --outfile=server/index.js
```

Should a native dependency resist bundling, copy `node_modules` wholesale instead.

**3. Exercise the server.** Run it directly over stdio and poke at it with the MCP inspector:

```bash
npx @modelcontextprotocol/inspector node server/index.js
```

**4. Validate, then pack.** The first command checks the manifest against the schema, and the second produces the archive:

```bash
npx @anthropic-ai/mcpb validate
npx @anthropic-ai/mcpb pack
```

**5. Sign for distribution.** The `sign` command takes the path of the bundle:

```bash
npx @anthropic-ai/mcpb sign dist/local-files.mcpb
```

**6. Install.** Drag the `.mcpb` file onto Claude Desktop.

**7. Try it on a clean machine.** Before shipping, test the bundle on a computer that lacks your development toolchain. The skill observes that when an MCPB works on the developer's machine and fails elsewhere, the cause is almost always a dependency that never made it into the bundle.